After Anneke added a second copy of the autoscaling process, her dashboard of waiting Claude Code sessions doubled overnight, although nobody at her engineering consultancy was doing more work.

Her panel was adding up identical numbers. In Claude Code self-hosted environments, in public beta on Team and Enterprise plans, the orchestrator starts runners as sessions queue, and two of its Prometheus series describe the whole environment (called `pool` in metric names). `claude_code_self_hosted_orchestrator_pool_pending_sessions` is the total of sessions waiting on a runner for the environment. `claude_code_self_hosted_orchestrator_pool_active_sessions` is the number of sessions currently assigned to an alive runner.

Both are environment-wide aggregates with the same value on every orchestrator instance, so they call for `MAX` rather than `SUM` across instances:

```
max(claude_code_self_hosted_orchestrator_pool_pending_sessions)
max(claude_code_self_hosted_orchestrator_pool_active_sessions)
```